**Q: The name says "Sales Pipeline," so I assume the Sales Pipeline for GoHighLevel plugin for Claude only handles deals. Is that correct?**

No, it covers more than deals. According to its listing in the Claude plugin marketplace, Sales Pipeline for GoHighLevel includes all MakeBox tools for GoHighLevel. The listing puts the count at more than 700 actions and says they cover contacts, conversations, calendars, workflows, invoices, emails, social posts, AI agents and more. Five of the plugin's six skills focus on deals, while the sixth, `more-gohighlevel-tools`, reads or changes the other parts of GoHighLevel and shows everything MakeBox can do there.